**Q:** I rewrote a nested loop to be linear and saw almost no change on my tiny test dataset. I assume that's normal and the payoff only shows up with lots of data?

**A:** That matches what Anthropic says in "Optimize code performance quickly," its October 6, 2025 article. Replacing O(n²) algorithms with O(n) implementations shows dramatic gains with large datasets but minimal difference with small ones. In this notation, O(n²) means the work grows with the square of the input size, as nested loops can cause, while O(n) means it grows in proportion to the input. A small test set leaves little room for that gap to appear. The article's general point is that the size of a performance gain depends on your starting point.